Small nonprofits use a grant-finding agent built on Claude Sonnet 5, and some of its listed deadlines passed last year. Logs show that the agent, running at `medium` effort, rarely calls the web search tools it was given.

Two levers raise tool use. One is the effort parameter, which trades intelligence against token spend. With Claude Sonnet 5, `high` or `xhigh` effort shows substantially more tool usage in agentic search and coding, so the developer moves up from `medium`.

The other is the prompt, which can state explicitly when and how to use the tools properly. If Claude Sonnet 5 is not using web search tools, the prompt should clearly describe why and how it should:

```text
Grant deadlines change every year, so remembered dates are unreliable. Search the web for each funder's current page, and report the deadline shown there.
```